Customers of a travel-itinerary site stare at a spinner while an autonomous assistant assembles their trip. The front-end developer would like to show what is going on, and she needs to know what actually passes between her app and the assistant.

In Claude Managed Agents (beta), that traffic consists of events: the messages exchanged between your application and the agent. Events include user turns, tool results, and status updates. A traveler's request for five days in Lisbon is a user turn, the output from a tool is a tool result, and status updates give her material to replace the spinner.

Events are one of four core concepts, alongside the agent (its model, system prompt, tools, MCP servers, and skills), the environment (where sessions run), and the session (a running agent instance doing a specific task). She creates an agent, sets up an environment, starts a session, and streams the responses.